The Check server in the Claude marketplace is a connection between Claude and the Check Payroll API, the programming interface of the US payroll infrastructure platform Check. Its listing names eight kinds of things that Claude can manage through it: companies, employees, contractors, payrolls, tax parameters, filings, payments and embedded UI components.